Token counts alone do not explain what a Claude Messages API call cost when it used the web search tool, since searches are charged on top of tokens. The missing number sits in the same `usage` object as `input_tokens` and `output_tokens`, nested one level down:

```json
"server_tool_use": {
  "web_search_requests": 1
}
```

Here the response involved a single search. A cost report should read `web_search_requests` under `server_tool_use` together with the token fields.